A release engineer wants a bot to post in Zoom when a build finishes. She already has an access token and now needs the address to call and the fields to send.

In the chatbot example of the Zoom plugin, a partner-built Claude plugin in the anthropics/knowledge-work-plugins repository, `sendChatbotMessage(toJid, accountId, content)` posts JSON with the token as Bearer authorization:

```javascript
const body = {
  robot_jid: process.env.ZOOM_BOT_JID,
  to_jid: toJid,
  account_id: accountId,
  content: content
};

const response = await fetch('https://api.zoom.us/v2/im/chat/messages', {
  method: 'POST',
  headers: {
    'Authorization': `Bearer ${accessToken}`,
    'Content-Type': 'application/json',
  },
  body: JSON.stringify(body),
});
```

A JID is an address such as `v1abc123xyz@xmpp.zoom.us`. `robot_jid` is the bot's own JID, `to_jid` is the recipient, `account_id` names the account, and `content` holds the message. A response that is not OK throws an error beginning `Send message error:`.